**Q: Where should the volumes in my quote request come from, and does the supplier really need more than the order quantity?**

A: Claude for Manufacturing's supplier-quote-request skill names three inputs in its bid-comparability reference: historical usage over a stated window, taken from the plant's ERP system; open demand currently on the books; and forecast or estimated annual usage, clearly labelled as a forecast. The supplier does need that context. The reference notes that suppliers price 100 a year very differently from 10,000 a year. A quantity given without volume context gets priced defensively, and the plant pays for that pessimism on every part. It also says the demand picture is worth making accurate rather than optimistic.